**Attaching a validation script to an event without a separate hooks file**

To tie a script such as `validate.sh` to an event directly in a Claude Code plugin's manifest, the author writes the event name first, then an entry with a matcher, then the list of actions. The plugin-dev manifest reference demonstrates this with a bash command set for the `PreToolUse` event and the `Write` matcher. The whole structure is the inline form of the `hooks` field in `plugin.json`:

```json
"hooks": {"PreToolUse": [{"matcher": "Write", "hooks": [{"type": "command", "command": "bash ${CLAUDE_PLUGIN_ROOT}/scripts/validate.sh", "timeout": 30}]}]}
```